Nadia's access token was rotated while a long reply was stopped partway. She wants to continue that reply with the new token and needs to know what the continuation will reuse.

Her app uses a message thread (beta) in the Anthropic Python SDK, which keeps the conversation on the server, with `resumption` enabled under the `resumption-2026-10-08` beta. The arguments of a call whose reply stopped early carry over to the resume, credentials included, unless she passes new ones or replaces them with `thread.update()`. The stopped call's `fallback_credit_token` is the exception and doesn't carry over.

Two cautions apply. New `extra_headers` replace all the earlier ones, `Authorization` included, so a new set must list every header that is still needed. The API also rejects a resume that changes most request fields, which makes a resume the wrong moment to rework the request.